**Q: How does the deep analysis in `modernize-assess` work, and do I get an architecture map out of it?**

In Single-system mode, the `modernize-assess` command of Anthropic's code-modernization plugin for Claude Code runs three subagents in parallel: two `legacy-analyst` agents and one `security-auditor`. Claude waits for all three, then synthesizes their results.

One `legacy-analyst` produces the map. It identifies the 5–12 major functional domains, which files belong to each, and how the domains depend on each other through control flow and shared data. The output is a markdown table and a Mermaid `graph TD` diagram, clustered with `subgraph` and limited to about 40 edges. The agent cites repo-relative paths and flags dangling references.